**Could someone walk me through the extremes of Claude prompt cache billing when 1-hour and 5-minute breakpoints are mixed? I'm new to this.**

The Claude API uses three token positions: `A` (last cache hit), `B` (last 1-hour `cache_control` block after `A`, or `A` if none) and `C` (last `cache_control` block).

Take a request where an earlier 1-hour breakpoint misses but the final 5-minute breakpoint hits. All three positions land on that hit, so the whole cached prefix is billed as a cache read and no cache writes are charged.

Now take a request where no breakpoint hits. Here `A` is zero and nothing is read. Tokens up to `B` are billed as 1-hour cache writes, and tokens from `B` to `C` as 5-minute cache writes.